# Timeline of an Earnings Update, From the Call to the Charts

The earnings-analysis skill, part of the earnings-reviewer agent plugin in Anthropic's financial-services GitHub repository, gives Claude a phased workflow for updating a view on a company after it reports a quarter. This timeline covers Steps 4 through 12.

**End of Phase 1, Step 4: themes from the call.** Claude listens to the earnings call or reads its transcript. It records five things: management's tone (confident, cautious or defensive), the topics management emphasized (product launches, geographic trends, competition), the analysts' questions as a signal of what concerns investors, the guidance given (raised, lowered, maintained or introduced), and any surprises or unexpected commentary.

**Phase 2, Analysis (2-3 hours, Steps 5-11).** The seven steps run in this order:

- Step 5: beat/miss analysis
- Step 6: segment, geographic and product analysis
- Step 7: margin analysis
- Step 8: guidance analysis
- Step 9: updating the financial model
- Step 10: updating valuation and price target
- Step 11: assessing rating impact

Step 9 is where the forecasts are revised. It updates estimates for the remaining quarters of the current year, for next year and potentially for the year after. Its template table lists revenue, EBITDA (earnings before interest, taxes, depreciation and amortization) and EPS (earnings per share) for each fiscal year, with the old estimate, new estimate, percent change and a brief reason.

**Phase 3, Chart Generation (1-2 hours, Step 12).** The workflow calls for 8-12 charts about quarterly trends and what's new. They should show quarterly progression, highlight changes such as beats, misses and estimate revisions, and stay simple and clear, since the update is a fast-turnaround report.

The repository states that its agents draft analyst work product for review by a qualified professional and do not make investment recommendations.